A systems administrator at a bank's software unit inherited an LLM gateway whose routing table uses in-house names like `prod-opus`. She wants Claude Code to treat the underlying model the same way before and after each upgrade.

Claude Code applies default assumptions about adaptive reasoning, the effort parameter, and the context window to any model ID that the installed version doesn't recognize, so an in-house alias leaves that treatment dependent on the version. She has two fixes. The first is to route Anthropic model IDs at the gateway. The second keeps her alias: she adds a `modelOverrides` entry that maps the Anthropic model ID to `prod-opus`. Either one holds the capability assumptions constant across Claude Code upgrades. On a cloud provider connection, declaring a pinned model's capabilities is a further alternative.